A team lead at a mobile studio mistyped the name of a hook event in the team's shared `.claude/settings.json`. When Claude Code flagged the file at startup, he worried that every permission the team had agreed on was now switched off, and he prepared to revert the whole commit.

A revert isn't needed, because what he saw is a Settings Warning. Claude Code reports a Settings Warning when only individual entries fail. An unknown hook event name is one example, and a malformed permission rule is another. Claude Code skips just those values, and the remainder of the file stays in effect, so the team's valid rules still apply.

A Settings Error is different: it covers invalid JSON or a value the schema rejects. To find the skipped entry, the lead runs `claude doctor` in his terminal and corrects that line.